Four caller values can be listed on a custom tool in the Claude beta Messages API. One is `"direct"`, and the other three share the `code_execution_` prefix: `"code_execution_20250825"`, `"code_execution_20260120"` and `"code_execution_20260521"`. They are written as an array of strings beside the tool's required `name` and `input_schema`. The optional field that takes them is `allowed_callers`.

```json
{
  "name": "lookup_order",
  "input_schema": {"type": "object"},
  "allowed_callers": ["code_execution_20260120"]
}
```